**`invalid_scope` and the forbidden-scope test**

`invalid_scope` is the `answer` expected in the logs for the scope test of workload authorization grants (beta) in self-hosted Claude Managed Agents. The test runs the allowed agent with a test vault whose credential adds only one thing: an existing scope that the agent can't have. Under that session's ID, the servers' logs should pair `answer` `invalid_scope` with `cause` `grant_refused`. When the logs show something else, the test still passes only if the administrator confirms that they issued the token without that scope.